**Q: Don't you need to know how to program before Replit is any use?**

A: No. As Anthropic describes it on its Problem Solvers page, which features leaders of companies that build on Claude, Replit is a place where anyone can take an idea and build it in natural language, meaning ordinary words, with no coding experience required. Anthropic puts the number of Replit users at over 50 million and says that many of them are "discovering for the first time that they have permission to build." Replit chose Claude in early 2024 for its coding capabilities.